**Mixing EFS and non-EFS customers on Amazon Bedrock**

*Maybe a silly question, but now that we offer Enterprise Frontier Safeguards through Bedrock, do we have to turn away a prospect who isn't interested in it?*

You can take them on. A platform on Amazon Bedrock is able to serve end customers who don't use Enterprise Frontier Safeguards (EFS). The prospect still needs a user profile, the record that identifies an end customer to Anthropic, and you create it without the attestation. A Bedrock project isn't needed for them. Two conditions come with this path. If their requests are retained, Amazon stores and reviews them. And serving them Claude Fable models or Claude Opus 5.6 requires setting your account's retention mode to `aws_review` in each Region you use.